**Following court dockets with a managed agent**

For litigation work, new filings, deadlines and deliverables on court dockets from Trellis and CourtListener can be watched by one of Anthropic's legal agent templates. The case, court and matter are named in a steering event, a message sent to the session:

```
Watch docket <case-id> in <court>, matter <matter-id>
```

Three worker subagents carry out the task: docket-reader, deadline-mapper and tracker-writer. The Claude Managed Agent template is matched to the litigation-legal plugin in anthropics/claude-for-legal, where it goes by `docket-watcher`.